DevRev is a plugin listed in the Claude marketplace on claude.com, where its one-line description reads "Search and update your company's knowledge graph". Once added to Claude, it lets Claude interact with the user's DevRev workspace in two ways: searching the enterprise knowledge graph and managing customer-product relationships. The listing covers both reading and writing, since the graph can be searched and also updated.